Developers on the Claude API, Claude Platform on AWS, Amazon Bedrock, or Claude Models on Google Cloud (Anthropic managed) can all control which tool calls their agents run. The feature that provides this control is Claude Managed Agents permission policies, with the types `auto`, `always_ask` and `always_allow`. Each of these platforms lists the feature at beta status.